**Q: My customer has their own bucket but never gave us an encryption key. Do I still need `external_key_id` when creating their workspace? And what's it called in C#?**

You don't need it in that case. A customer key is optional when you set up an Enterprise Frontier Safeguards (EFS) workspace for a customer's own bucket on Claude Platform. In the Admin API create-workspace call, `external_key_id` gets the customer's key only if you registered one.

C# names the field `ExternalKeyID`, as does Go. Java uses `externalKeyId`, and PHP uses `externalKeyID`.

If you do set it for a customer, know that attaching a key is permanent. Anthropic's record of the key can't be deleted, even after you archive the workspace and delete the user profile.